Three skills in Claude for Manufacturing read a raw export as well as the consolidated dataset, for two reasons: the dataset holds no high-frequency sensor trace, and normalizing a value can make it differ from what was recorded. The file `shared/contracts/consolidated-dataset.md` sets this out. Otherwise the default for data-dependent skills is the dataset, not the raw sources. Joining and mismatch classification happen in one place only, the foundation-layer skill that Anthropic's plugin calls `data-consolidate`.